Building AI applications and workflows under stringent security standards, and backing digital transformation initiatives with frontier AI capabilities, were two things Anthropic said federal agencies could now do as of April 2, 2025. It tied both to Claude's authorization on Google Cloud's Vertex AI for FedRAMP High (Federal Risk and Authorization Management Program) and Department of Defense Impact Level 2 (IL2) workloads.